A junior equity analyst at a small research shop spends her mornings pulling company figures by hand and wishes Claude could fetch them during a conversation, with a way to see where each number came from. Daloopa is built for that kind of need. It is a connector listed on the Claude marketplace at claude.com, and its listing describes it in one line: "Financial fundamental data and KPIs with hyperlinks." KPIs are key performance indicators, the measures used to track how a business is doing.

The fit comes from both halves of that description: Daloopa supplies the financial data, and it supplies links alongside the data. To get it, she opens the Daloopa page at https://claude.com/marketplace/plugins/daloopa-connector and selects "Add to Claude," which opens in a new tab.